Generating a standard Claude response, streaming tool calls at fine granularity and working with a context window of 1M tokens all stay inside Anthropic's stricter data arrangements for the Claude API. Each is covered by zero data retention, whether the organization has Legacy ZDR or the beta Enterprise Frontier Safeguards arrangement (EFS ZDR), and each is covered by HIPAA readiness too. The three entries are the core Messages API, fine-grained tool streaming and the 1M token context window, and every one is reached through `/v1/messages`.